A trial partner hands a junior lawyer three assignments on one case: put the events in order, prepare questions for a key witness, and write one part of the upcoming brief so that it sounds like the firm.

Anthropic's Claude for Legal repository has a matching agent for each in its `litigation-legal` plugin. The Chronology Builder builds or updates a chronology from declared sources and uploads. Deposition Prep builds a deposition outline tied to case theory, with documents and impeachment. The Brief Section Drafter drafts a brief section in house style, consistent with case theory.

```
/litigation-legal:chronology
/litigation-legal:deposition-prep
/litigation-legal:brief-section-drafter
```

Each result is a draft for attorney review. The plugins have explicit gates before anything is filed, and the lawyers remain responsible for the positions in the brief.